**What goes in the traceability YAML for an MCP SEP? Only the MUSTs?**

It covers more than the MUSTs. For a Model Context Protocol (MCP) Specification Enhancement Proposal (SEP), the conformance traceability file is named `sep-NNNN.yaml` and belongs in the MCP conformance repository. It maps every MUST, MUST NOT, SHOULD and SHOULD NOT in the SEP's Specification section to either a check ID or a documented exclusion. When an exclusion exists because of a framework gap, it also needs a tracking issue.

SEP-2484 defines the traceability format and the dispute process, so follow it when you build the file. A Standards Track SEP that introduces or modifies observable protocol behavior needs this file before it can reach `final`.